**Restoring a silenced bell in Apple Terminal**

An Apple Terminal bell that went quiet after Claude Code's `/terminal-setup` ran can be restored in Settings → Profiles → Advanced by turning "Audible bell" on again. The command switches that bell off in its normal operation, which explains the silence. There is a mode in which `/terminal-setup` keeps its hands off the bell setting so that the sound remains audible: Claude Code's screen reader mode.